**HTTP 407 in Claude Code's artifact fetch error**

```text
artifact content fetch failed (proxy refused the connection: HTTP 407)
```

This Claude Code message means that the proxy requires credentials and didn't get them. It appears when Claude reads an artifact through the proxy set in `HTTPS_PROXY` or a related proxy variable, and 407 is the proxy's answer to the request for a tunnel. To fix it, put the credentials in the proxy URL, which is the basic authentication setup for a proxy.